Novelist Beatriz tracks her manuscript revisions in a task tracker connected to Claude. She likes having Claude help with the list, but she wants to say yes herself each time it touches the tracker.

Two Claude settings together give her that. First, she leaves the tool's permission at **Needs approval** under the connector's tool permissions; at **Always allow**, Claude would skip the question. Second, if her message box has the permission mode setting, she selects **Manual**, since in **Auto** Claude can use a **Needs approval** tool without asking unless an automated check flags the action as risky. New conversations can start in **Auto**, so she checks each time.

These settings cover Claude's own tool use. An interactive connector's app, shown in the conversation, can still use its connector's tools without a prompt when she selects something in it.